**One checklist, two destinations**

Priya, a backend lead, wrote a release checklist that her team runs in Claude Code. She wants it to start only when someone asks for it and to show which input it expects. A Claude Code skill fits this need: a `SKILL.md` file of instructions with settings in its frontmatter header.

```yaml
---
name: release-check
description: Runs the pre-release checklist
disable-model-invocation: true
argument-hint: "[version]"
---
```

Claude Code skills at any level, plugin skills included, can use every frontmatter field that Claude Code defines, so both `disable-model-invocation` and `argument-hint` are valid here. That freedom ends outside Claude Code, where only the fields in the Agent Skills open standard are allowed. Before Priya uploads the checklist to claude.ai or sends it through the Skills API, she has to remove those two lines.